A platform engineer named Tomasz is writing a wrapper library that several teams at his logistics company will depend on for years. He is deciding whether to promise those teams a stable interface for working with tunnels on the Claude API.

Two properties of the Tunnels API shape that decision. First, it is in research preview and may change without a deprecation period, so Tomasz cannot count on a transition phase before something is altered. He marks this part of his library as experimental. Second, requests to it require a specific header:

```
anthropic-beta: mcp-tunnels-2026-06-22
```

He adds that header inside the wrapper so that every call to the Tunnels API, such as `GET /v1/tunnels` for listing tunnels, carries it and no team has to remember it.